**Silent loss of attribution for a quickstart's Managed Agent**

A Managed Agent created by a Claude quickstart can drop out of attribution without any error being raised. The claude-quickstarts CLAUDE.md warns that this happens when the agent's tag value has the wrong shape, and it limits contributors to lowercase letters, digits and hyphens. Nothing has to be set on sessions, since each one takes the tag from its agent. The tag in question is `metadata.anthropic_cookbook`, set to `claude-quickstarts/<quickstart-directory>`.